**Separating agent outputs from user inputs**

An application that returns results from a Claude Managed Agents session wants the report and charts the agent created, without handing back the file the user supplied. A session's file listing contains both kinds, so it has to be filtered. Files with `downloadable` set to true are the ones the agent generated. In Python, the listing comes from the beta method `client.beta.files.list`, given the session ID as `scope_id` and `betas=["managed-agents-2026-04-01"]`.

```python
outputs = client.beta.files.list(scope_id=session_id, betas=["managed-agents-2026-04-01"])
generated = [f for f in outputs.data if f.downloadable]
```